Unreal Engine Skills, the Claude Code plugin for controlling Unreal Editor, needs setup on the editor side before use. Two Unreal Editor plugins must be enabled: ModelContextProtocol and AllToolsets. With both enabled, the MCP (Model Context Protocol) server is started by entering this command in the console:

```
ModelContextProtocol.StartServer
```

Once connected, the user can ask Claude to work on the Unreal project.